**Q: We run Claude Opus 5.6 at `xhigh` effort from the Java SDK with compaction enabled. Is 16,000 enough room for the summary?**

Not at that effort level. For compaction (in beta), 16,000 is the general minimum output limit for Claude Opus 5.6 summaries. At `xhigh` or `max` effort, the minimum rises to 64,000, and you should stream the response. Effort is the main control for how much the model thinks. In Java the limit is named `maxTokens`, as it is in PHP. C# and Go call it `MaxTokens`, and the API parameter is `max_tokens`. So set `maxTokens` to 64,000 or higher and turn on streaming.